A developer at a publishing company has an agent that asks an editor for approval before certain tool calls. Editors miss those requests, so he planned to build a timer that nags them.

The Claude Agent SDK already reports this situation through the `Notification` hook, a callback that receives the agent's system notifications. In SDK sessions, Claude Code runs it with the `permission_prompt` type once a permission request has waited about six seconds on his `canUseTool` callback. This requires TypeScript Agent SDK v0.3.233 or later, or Python Agent SDK v0.2.139 or later, so he checks his installed version first. In TypeScript, he registers a callback of his own in the `query()` options:

```typescript
hooks: {
  Notification: [{ hooks: [notificationHandler] }]
}
```

The handler can forward the notification's `message` to Slack and return `{}`.